**Did Fountain compare other models before going with Claude, and what tipped the decision?**

It did. Anthropic's case study says Fountain, a frontline workforce management platform, evaluated multiple AI models and then selected Claude as the foundation of its AI-native strategy. The team was particularly impressed by Claude's reliable reasoning and low hallucination rates, its naturally helpful tone, and its high context capacity for processing long hiring histories. Those are Fountain's own impressions, and the case study does not tie them to a particular model version. Will Jensen, Fountain's Senior Director of Strategic Projects, said: "Claude models stood out to us because they align with how we think about trustworthy AI in frontline work."